The `fallbacks` request parameter opts a Claude Fable 5.2 (`claude-fable-5-2`) request in to server-side refusal fallbacks, a beta feature of the Claude API. On a policy decline, the API re-runs the same request on the fallback model inside the same call. Leave the parameter out, and a refused request simply stops. Including it by default is recommended for `claude-fable-5-2` code.

```typescript
betas: ["server-side-fallback-2026-07-01"],
fallbacks: [{ model: "claude-opus-4-8" }],
```

These TypeScript options go on `client.beta.messages.create`. The Batches API rejects `fallbacks`, and Amazon Bedrock, Vertex AI and Microsoft Foundry do not offer it.